**When Claude Code merges host settings by default, and what can stop it**

Merging a host application's managed settings (parent settings) into the admin policy is normally something an administrator requests by setting `parentSettingsBehavior` to `"merge"`. One situation merges by default: a session in the Code tab of Claude Desktop in which the `code` settings from a gateway apply. Parent merging can also be switched off by the program Claude Code runs at startup to compute managed settings. That program is the `policyHelper`, an executable named in the MDM policy or managed settings file.